**HTTP API calls to Vercel from Claude Tag**

Requests that Claude makes to Vercel from a Claude Tag channel go to Vercel's HTTP API. No MCP server fills this role, and a connector that a member set up personally on claude.ai is not what carries these requests either. The integration making the calls is the Vercel connector in Claude Tag, whose connect form has `api.vercel.com` preset as the allowed website.